# Deciding how tools get approved in Claude Code self-hosted sessions

Sessions in a self-hosted environment (Claude Code cloud sessions on your own runners, in public beta on Team and Enterprise plans) have no terminal. A tool call that nothing pre-approves raises a prompt in the session UI, and the turn waits until the user answers there.

**Keep the defaults when routine work already flows.** Anthropic's control plane delivers each session's tool list and permission rules with the work payload, and the default configuration pre-approves routine calls such as `Bash`. Accept edits mode additionally lets Claude make most file edits in most cloud sessions without asking.

**Add allow rules when a few known tools keep prompting.** Put them in your wrapper script, the executable the runner starts in place of the Claude Code binary:

```bash
#!/bin/bash
exec "$CLAUDE_RUNNER_CLAUDE_BIN" "$@" --allowed-tools "Bash(bazel *) Bash(yarn *) mcp__internal__*"
```

These rules extend the control plane's rules and do not replace them, because list flags accumulate across occurrences.

**Deny tools when the defaults are too broad.** A shorter `--allowed-tools` list cannot narrow anything. Append `--disallowed-tools` after `"$@"`, and the tools you list are denied even where another rule allows them.

**Consider auto mode when you want actions reviewed automatically.** In this permission mode, a classifier model examines actions ahead of execution and blocks what it rejects. Switching to it does not loosen deny rules, since a call they block is blocked in every mode. Pin auto mode only on environments whose session containers have default-deny network egress and the rest of the deployment hardening.